Compaction users should leave room for long summaries on Claude Opus 5.6, and this holds for every starting model. A second step depends on how your client receives output. If you stream summaries, use LiteLLM, or have a client that waits for text, show progress and avoid timeouts. That step applies to Messages API code from Claude Opus 5.5, 5, 4.8, 4.7, 4.6, 4.5, 4.1, Claude Sonnet 5.5, or Claude Sonnet 5.